**A shorter run for a classroom demonstration**

Priya teaches an evening software course and wants her students to watch an AI agent build an application, but she has far less time than a full build needs. She is using the Autonomous Coding Agent Demo, the `autonomous-coding` quickstart in Anthropic's anthropics/claude-quickstarts repository. Building all 200 features in that demo typically requires many hours across multiple sessions.

The number comes from a prompt file, so she can lower it. The initializer agent, which runs the first session and writes the test cases into `feature_list.json`, takes its instructions from `prompts/initializer_prompt.md`. Priya opens that file and changes the "200 features" requirement to a smaller number. The demo's README suggests 20-50 features for a quicker demo and explains that 200 was chosen for comprehensive coverage. She then starts the demo as usual:

```bash
python autonomous_agent_demo.py --project-dir ./my_project
```